A logistics company on Claude Enterprise lets dispatchers ask Claude to look up routes and rebook shipments. Its platform engineer wants to let lookups run while stopping a rebooking, even when Claude proposes both in one response.

Inference hooks, available only to Claude Enterprise organizations, let the company run an AI security server: an HTTPS service that receives signed requests from Anthropic and answers allow or deny. When Claude produces tool calls, Anthropic sends one request, a tool call frame with `type` set to `"tool_call"`, that lists them.

A single verdict covers the entire frame, so the engineer cannot approve the lookup and reject the rebooking separately. The server should inspect every `tool_use` block and reach one decision. To stop the rebooking it denies the frame, lookup included. If the calls are acceptable, it returns:

```json
{"action": "allow"}
```